# Recipe: writing the `pyproject.toml` dependencies for `anthropic` Python SDK 1.x with uv

This recipe covers a uv-managed project that reaches Claude through the `bedrock` extra of the `anthropic` Python SDK, builds a custom transport for the SDK, and calls a weather API with `httpx`. The result looks like this:

```toml
dependencies = [
    "anthropic[bedrock]>=1,<2",
    "httpx2>=2.0",
    "httpx>=0.27",
]
```

**Line 1: the SDK.** Keep the style that the file already uses. A range is `anthropic>=1,<2`, a compatible release is `anthropic~=1.0` (`^1.0` in Poetry), and an exact pin is `anthropic==` plus the latest 1.x version. The extras `[bedrock]`, `[vertex]` and `[aiohttp]` carry over without change.

**Line 2: the new HTTP layer.** SDK 1.x is built on `httpx2`, a fork of `httpx`, and installs it transitively. This project imports `httpx2` itself to build the transport, and a direct import should be declared. Releases of `httpx2` begin at 2.0, so the `>=0.27` from the line below must never be reused here. To match the version that `anthropic` resolved, consult `pip index versions httpx2`.

**Line 3: the old library, conditionally.** The module that calls the weather API imports both `httpx` and `httpx2`, and only the objects destined for the SDK use `httpx2`. That non-SDK traffic is why `httpx` is still listed. A project with no such use drops the line.

**Last step: relock.** The lockfile still describes the old requirement until it is regenerated with the project's own tool:

```bash
uv lock
```

Projects on other tooling run `poetry lock`, `pip-compile` or `pipenv lock`.